`team_chat:write:search_channels` is the granular OAuth scope for the Zoom Team Chat endpoint named Search user's or account's channels. It is also listed as `team_chat:write:search_channels:admin`. The action in the middle of the scope name is `write`, even though the endpoint performs a search. The endpoint belongs to the account-level channel group in `granular-scopes.md`, the reference that the Zoom plugin in Anthropic's `knowledge-work-plugins` repository uses to map Zoom API endpoints to scopes.